**I typed `Retrieve` out of habit to fetch a Managed Agents environment by ID. What's the method really called in the Anthropic Go SDK?**

`Get`. Fetching a single environment is `client.Beta.Environments.Get`, which takes a context, the environment ID (an `env_...` value) and an `anthropic.BetaEnvironmentGetParams{}`. To list environments instead of fetching one, call `client.Beta.Environments.List` with the context and an `anthropic.BetaEnvironmentListParams{}`; that call has no ID argument. Both methods sit under the SDK's `Beta` namespace, and both return a result together with an error that you should check.

```go
env, err := client.Beta.Environments.Get(ctx, environment.ID, anthropic.BetaEnvironmentGetParams{})
if err != nil {
    panic(err)
}

environments, err := client.Beta.Environments.List(ctx, anthropic.BetaEnvironmentListParams{})
if err != nil {
    panic(err)
}
fmt.Println(env, environments)
```